Auto mode changes how Claude handles actions taken through its Google Workspace connectors (Gmail, Google Calendar, and Google Drive). In this mode, actions such as sending an email can run without asking the user. There are two exceptions: an automated check flags the action as risky, or the user's organization requires approval. The automated check can miss risky actions. Manual is the choice for a user who wants to approve the actions personally.